Repository skills and Skills API skills coexist on one Claude Managed Agents session (beta). Repository skills come from the root `.claude/skills/` directory of a mounted GitHub repository and are discovered only on `anthropic_cloud` environments. Skills API skills are attached to the agent with `skills=[{"type": "custom", "skill_id": ...}]`. When a session has both, both kinds show up in the agent's list of skills.